Tunde has been asked to plan a tool that lets staff put questions to a long internal handbook. His current method is to search the file by hand and paste a passage into a chat, and he needs a list of what to build to replace it.

Retrieval-augmented generation (RAG) with Claude fits, and the Claude Academy course on Claude with Google Cloud's Vertex AI lays out the complete pipeline in six steps:

1. Chunk the source text into manageable pieces.
2. Generate embeddings, the lists of numbers that represent each chunk.
3. Store them in a vector database, which is optimized for storing, comparing and searching such lists.
4. Embed the user's query with the same embedding model.
5. Find the stored embeddings most similar to the query.
6. Build the final prompt, which gives Claude the question and the most relevant chunk.